`anthropic.BetaBedrockAgentNewParams` is the Go SDK's parameter type for creating an agent in Claude Managed Agents on Amazon Bedrock (beta). Its general name is `BedrockAgentCreateParams`, which C# and Java qualify as follows:

```text
C#:   Anthropic.Models.Beta.Bedrock.Agents.BedrockAgentCreateParams
Java: com.anthropic.models.beta.bedrock.agents.BedrockAgentCreateParams
```

The agent, session and memory store resources on Amazon Bedrock have parameter types of their own like this one, and each type shows the fields of its request.